`enabled`, the Claude Tag setting that turns Claude on or off, has one inheritance path that no other setting shares. A Slack channel can also be set up under a second workspace of its Enterprise Grid. When neither the channel nor its own workspace sets `enabled`, a `true` stored for the channel under that second workspace takes priority over the organization's Slack defaults. The Claude Tag API (beta, Claude Enterprise only) returns that `true` in a read with inherited values. In channels shared across workspaces, however, Claude might follow only the Slack defaults, and no response reveals this.